`/onboard-client` is a guided wizard in the SearchAtlas Toolkit plugin on the Claude marketplace, used to onboard a new client into SearchAtlas. It supports two paths. One pulls full brand data automatically from an existing SearchAtlas brand vault, and the other builds a brand vault from manual input.